Support tickets at a camera retailer are triaged by an agent, and a small monitor counts how many jobs ran out of money. It tallies them by reading each thread's idle event, and the count comes out lower than the number of paused jobs.

The monitor reads the wrong level. In Claude Managed Agents (beta), a session budget is a spend cap, and a thread's last request can both cross that cap and finish its turn. That thread reports `end_turn` on its `session.thread_status_idle` event, exactly as if nothing special had happened. The session itself still reports `budget_reached`.

The reliable signal is the session-level `stop_reason`, found on the `session.status_idle` event. Counting those events where the value is `budget_reached` captures every budget pause, including those in which a thread ended with `end_turn`.